A developer who likes to understand her tools is about to add a company-knowledge plugin to Claude. She wants to know whether any part of it runs at set moments, and if so, when.

The plugin is the Glean plugin for Claude, and its marketplace listing on claude.com shows two hooks, components that run at a given point. The first, PreToolUse, runs before a tool call. The second, SessionStart, runs when a session starts. Those are the two moments for her to note: the start of a session, and the point just ahead of a tool call. The hooks are included alongside the Glean plugin's six skills and six agents, and the plugin runs on the user's computer.